**Q: How is a transaction's fiat value aligned to an invoice in TRES, and what does a "locked period" error mean there?**

The `tres-invoice-bill-matching` skill in the TRES Finance plugin for Claude Code uses this mutation, and only when the user has opted in:

```graphql
mutation AlignFiat($id: String!, $newFiatValue: String!, $currency: String) {
  setManualFiatValue(id: $id, newFiatValue: $newFiatValue, currency: $currency) { success }
}
```

According to the skill, `id` is the sub-transaction ID, `newFiatValue` is the invoice or bill's `origAmount` passed as a string (for example `"123.45"`), and `currency` is `"usd"`. An error about a "locked period" means the accounting period containing the transaction is closed. The skill tells Claude to surface that to the user and not to try to force the change.